A developer at an enterprise resource planning vendor generates one tool definition per internal API operation and ends up with about 12,000. He wants to send all of them and let Claude pull in what each question requires.

The Claude API's tool search tool suits this design. Tools marked `defer_loading: true` stay out of the context window until Claude finds them by searching. There is a ceiling, though: a single request can include at most 10,000 tools with `defer_loading: true`.

His full catalog is roughly 2,000 over that maximum. Because the limit is counted for each request, his application can choose a subset before calling the API. A question from the payroll screen could carry the finance and HR definitions and leave out the warehouse ones, so the number of deferred tools in that request stays at 10,000 or fewer.